The Enterprise Search plugin in anthropics/knowledge-work-plugins makes extensive use of `~~category` references as source labels in its search output. A `~~category` reference is a placeholder for a type of tool, and in results it appears in forms like `~~chat:` and `~~email:`. The plugin's CONNECTORS.md file states that these labels are intentional: they are dynamic category markers that resolve to whatever tool is connected.